**Q: Nobody told me which Claude model to use for this prototype. Is there an official default, and does it come with strings attached?**

The default model is Claude Opus 5.6, the current Opus. It offers a 1M context window and 128K max output. Thinking is always on, and `effort` defaults to `medium`. Pricing is unchanged from its predecessor, Claude Opus 5.5: $4 per million input tokens, $20 per million output tokens, and $0.20 per million tokens for cache reads.

The main condition concerns data retention. Opus 5.6 requires 30-day retention unless Anthropic has authorized your organization to use this model with zero data retention.